# Worked example: a Claude Desktop SSH session behind a proxy

Priya uses Claude Desktop to run a Claude Code session over SSH on a Linux build machine named `devbox`. The machine needs a proxy and a CA certificate, and she exports both variables in `~/.bash_profile` there. Her first message to Claude fails with an error of the form `The connection from <host> to the API failed`. A related message, `Claude Code on <host> couldn’t verify the API connection’s certificate`, would lead her to the same fix.

**Why her exports didn't help.** A Desktop SSH session can start without the proxy and CA variables defined in `~/.bash_profile`. The same is true of `/etc/profile`, `~/.profile`, `~/.zprofile` and `~/.zshrc`, so moving the exports to one of those files isn't a fix.

**Where the variables go.** On a Linux remote machine they belong in `~/.claude/settings.json`. Priya edits the copy on `devbox`, leaves the keys that it already contains in place, and adds an `env` block with her own proxy address and certificate path in this shape:

```json
{
  "env": {
    "HTTPS_PROXY": "http://proxy.example.com:8080",
    "NODE_EXTRA_CA_CERTS": "/etc/ssl/certs/example-ca.pem"
  }
}
```

`HTTPS_PROXY` names the proxy, and `NODE_EXTRA_CA_CERTS` points to the CA certificate file.

**How she tests it.** She works through three checks in order and stops at the first success:

1. Send the same message to Claude again.
2. If it fails again, start a new session.
3. If the new session also fails, find out whether another file on `devbox` sets a proxy or CA variable.